**If I set `strict: true` on my Claude tool definitions, does the data handling differ from structured outputs? Does anything get kept?**

Strict tool use (`strict: true` on tools) falls under the same terms as structured outputs, because both run through the same grammar pipeline. Their zero data retention (ZDR) eligibility is qualified, and restrictions apply to Covered Models.

Under those terms, neither your prompts nor Claude's outputs are stored. The one thing retained is the JSON schema, which is cached for up to 24 hours. That window is counted from the last time the schema was used, not from the first time you sent it.